# Troubleshooting: Claude Code features missing on a particular platform

Each problem below traces to a platform feature that Claude Code gained in a dated 2025 release. Compare the output of `claude --version` with the version listed.

**Claude Code on Alpine or another musl-based Linux distribution.** Support for these distributions arrived in 1.0.73 on August 11, 2025, with a condition attached: it required a separate installation of ripgrep, the search tool. Check both the version and the presence of ripgrep.

**The built-in ripgrep is not wanted.** Claude Code began using its built-in ripgrep by default in 1.0.84 (August 18, 2025). The opt-out was an environment variable:

```bash
export USE_BUILTIN_RIPGREP=0
```

**A host should not go through the proxy.** Version 1.0.93 (August 26, 2025) added `NO_PROXY`, an environment variable naming the hostnames and IPs that bypass the proxy. Earlier versions predate this support.

**Pasting an image on Windows does nothing.** The Windows shortcut for pasting an image from the clipboard was alt + v, and it also shipped in 1.0.93.

**`/terminal-setup` does not handle WezTerm.** The command gained WezTerm support in 1.0.110, released September 10, 2025.

**`/model` does not check the model name typed after it.** Validation of provided model names came in 1.0.111, released on the same day, September 10, 2025. On that version or a later one, recheck the spelling of any name that fails validation.